A platform engineer named Tobias is reviewing a teammate's first Terraform change, which adds a text document to a memory store. He wants a checklist of what the block must contain and what it may contain.

The block is an `anthropic_beta_bedrock_memory` resource from the Anthropic Terraform provider, which is beta pre-release software. Three arguments are required, and all three are strings: `content` holds the document's text, `memory_store_id` names the store that it goes in, and `path` gives its location, such as `/projects/foo/notes.md`. Two arguments are optional. `betas` is a list of strings to send in the `anthropic-beta` header, and `precondition` is a condition that the memory must meet before an update applies. Tobias checks that the three required arguments are present, and he does not flag a block for lacking `betas` or `precondition`.